The `config` prop of `ZoomSDKProvider`, a component from `@zoom/meetingsdk-react-native`, takes an object. The example in the Meeting SDK React Native setup guide of the partner-built Zoom plugin (anthropics/knowledge-work-plugins) fills in four fields. `jwtToken` holds the Meeting SDK JWT and is shown as a placeholder, `domain` is `'zoom.us'`, `enableLog` is `true`, and `logSize` is `5`.

```tsx
<ZoomSDKProvider
  config={{
    jwtToken: '<MEETING_SDK_JWT>',
    domain: 'zoom.us',
    enableLog: true,
    logSize: 5,
  }}
>
  <App />
</ZoomSDKProvider>
```